Frontmatter hooks in a Claude Code project subagent are gated by workspace trust. They run only after you accept the workspace trust dialog for the folder the agent file came from. A `-p` session doesn't count as accepting that dialog. This differs from frontmatter hooks in a project skill, which can run under `-p` in a folder you haven't trusted.